Polly, a team engagement plugin in the Claude marketplace, lists several kinds of activity among its capabilities. It can create polls, surveys, quizzes and team check-ins. For repeating routines, it runs recurring standups and pulse workflows. The listing also says that Polly supports Q&A and interactive team participation, all from within Claude.